# Decision Guide: Rolling Buffer, Compaction, or Both

Computer use agents built on Claude accumulate screenshots quickly. Anthropic's May 13, 2026 article "Best practices for computer and browser use with Claude" offers two techniques for controlling that growth.

**Rolling buffer.** Only the N latest screenshots are retained. Ahead of every API call, older image blocks are replaced with a brief stand-in, for example a text block saying "[Image omitted]". Anthropic calls this the simplest way to keep token counts bounded. A cache-aware version prunes in batches.

**LLM-based compaction.** The full conversation is summarized before it is discarded. The summary records what happened, what the user requested, what is finished and where to resume. A few recent screenshots stay next to it so the agent can see what it is currently looking at.

## Which to choose

**Is the task under about 50 actions?** A rolling buffer alone is fine, in Anthropic's view.

**Is it longer?** Combine the buffer with compaction. Anthropic warns that anything outside the buffer is gone, including the original instructions, what the agent has already tried and where it is in the task.

**How should the two share the work?** Anthropic describes them as complementary. The cache-aware rolling buffer runs turn to turn and keeps token growth manageable. Compaction runs occasionally and reclaims the remainder of the context window without losing earlier context.

**How often should compaction run?** Rarely. Every compaction invalidates the prompt cache by design, so triggering it every few turns works against caching.